**Our nightly export lists everything in parallel with big pages and sometimes gets `529`. Should I retry immediately?** *It runs against a self-hosted Claude Managed Agents server.*

Wait first. The response includes a `retry-after-ms` header, and you should retry after the time that it gives. On a self-hosted server, a `529` on a list request means that the request timed out under load: the server held it for up to 60 seconds and then returned the error.

Your export pattern adds to that load in two ways, and both can be adjusted. Request smaller pages, or send fewer list requests at once.